Claude Tag does not limit its attention to messages that mention @Claude when it is part of a Slack group DM, a direct message conversation among several people. Anthropic's Claude changelog entry of October 2, 2026 states that Claude "reads every top-level message in the group DM and may reply without a mention." An @Claude mention is how a user starts a request, but later replies can come without one.